The operations director of a small medical charity has messy field data and no way to rebuild the systems that produce it. He asks whether anyone has improved decisions by fixing one step only. The International Rescue Committee (IRC) tried that in 2025. It left its data pipeline alone and changed a single variable, visualization, meaning how the numbers are displayed to the people who use them. For this pilot, the IRC deployed Claude Enterprise to two groups: frontline health staff and measurement specialists. Burkina Faso was one of the pilots, and an in-kind license from Anthropic supported it. The narrow scope suited the IRC's position, because national ministries of health run most facilities that it supports, and the IRC can't control how they collect data.